**Decision guide: does this Claude API feature need tool use?**

Tool use lets Claude request an operation in structured form, which your code or Anthropic's servers then run. It suits tasks that text alone cannot accomplish, and those fall into four groups: side effects, fresh or external data, outputs with a guaranteed shape, and calls into existing systems. Work through these questions for a planned feature.

1. **Does something have to change in the world?** Sending an email, writing a file and updating a record all count. The model can put such an action into words, yet performing it takes a tool.
2. **Does the answer depend on information the model lacks?** Today's weather, a current price and the rows of a database are typical. Whatever lies outside the training data, or belongs specifically to your system, has to be fetched by a tool.
3. **Must the output have fixed fields, or must the request reach a system you already run?** Either one points to a tool.

A yes to any question favors tools. If every answer is no, leave them out. Summarizing a passage, translating it or answering a general-knowledge question draws on training alone. A one-shot question and answer with no side effects gives a tool nothing to execute.

Finally, weigh the delay. Each tool call adds a minimum of one more round trip. When the task is lightweight and the response trivial, that latency can outweigh the work itself, which makes tool use a poor fit.